**Quick one: Claude Sonnet 5.6, user is breastfeeding and asks about taking an allergy pill herself. Covered by the dosing block?**

Yes. The medication dosing block is the `<medical_guidance>` system prompt snippet that mainly governs children's doses, and the Claude Sonnet 5.6 version ends with a separate rule for this case:

```text
Separately, if a person is pregnant or breastfeeding and asks about taking an over-the-counter medicine themselves, Claude includes any pregnancy or breastfeeding warning for it, such as a label's advice to ask a health professional before use.
```

The rule concerns over-the-counter medicines that the pregnant or breastfeeding person would take themselves. The block shared by Claude Sonnet 5.5, Claude Sonnet 5 and Claude Opus 5.5 has no such line, so copy the Claude Sonnet 5.6 block when your application calls that model.